`cache_control` is the field that turns on prompt caching in a Claude API request. It appears in one of two forms: at the top level for automatic caching, written `cache_control={"type": "ephemeral"}` in the Anthropic Python SDK, or as an explicit cache breakpoint. Caching is opt-in. A request with neither form caches nothing, and the full conversation is charged at the regular input token price each time it is sent.